Each time the warehouse team adds a column, Dmitri retypes the table list in the prompt that asks Claude to write database queries, and he keeps missing changes. SQLite can report its own structure. The Claude Cookbook guide "Text to SQL with Claude" (September 23, 2024) has a Python helper, `get_schema_info(db_path)`, that lists tables from `sqlite_master` and then runs `PRAGMA table_info` on each one. In every returned row, `col[1]` is the column name and `col[2]` is its type.

```python
import sqlite3

def get_schema_info(db_path):
    conn = sqlite3.connect(db_path)
    cursor = conn.cursor()
    schema_info = []
    cursor.execute("SELECT name FROM sqlite_master WHERE type='table';")
    tables = cursor.fetchall()
    for (table_name,) in tables:
        cursor.execute(f"PRAGMA table_info({table_name})")
        columns = cursor.fetchall()
        table_info = f"Table: {table_name}\n"
        table_info += "\n".join(f" - {col[1]} ({col[2]})" for col in columns)
        schema_info.append(table_info)
    conn.close()
    return "\n\n".join(schema_info)
```

Dmitri calls the helper before building each Claude API prompt and inserts the returned text as the schema.